**Links and exclusions in the srt Windows profile grant**

A junction or symbolic link is never granted through or written on by the Windows (alpha) profile read grant of Anthropic Sandbox Runtime (srt). When an excluded name is itself a link, such as `.ssh` or `.config` pointing into a `dotfiles` directory, the exclusion follows it. The target, if inside the profile, is excluded in its place, or becomes a directory of which only the right children are excluded, and is recorded with the grant at its real location. Links are resolved one at a time and only while they stay on the machine's drives; one leading to a network share is reported and not followed.